**Q: Partial streaming events from `claude -p`. Which flag?**

`--include-partial-messages`. It tells the Claude Code CLI to add partial streaming events to its output. Two other flags are required alongside it: `--print` (short form `-p`), which runs the query and then exits, and `--output-format stream-json`. A full command looks like this:

```bash
claude -p --output-format stream-json --verbose --include-partial-messages "query"
```

Print mode's other output formats, `text` and `json`, don't meet the requirement. If your script currently runs with `--output-format json`, switch it to `stream-json` before adding the flag.